Winning back a customer who has gone silent starts with an honest acknowledgment of the gap and no selling, in 90 words or fewer. Ten days in, a second note of at most 80 words reports what is different now, for example new hours, a new service, or a new capability. On day +28, a last message limited to 70 words supplies a concrete reason to return that is tied to a time limit. This four-week, three-message plan is the quiet-customer re-engagement pattern that Anthropic's Small Business plugin sets out in its outreach-composer skill.